**I've been clicking around platform.claude.com looking for our Claude Enterprise parent org so I can make a compliance key. Why can't I find it?**

It isn't there. Claude Enterprise parent organizations do not appear in Claude Console (`platform.claude.com`). A Claude Enterprise tenant has one parent organization, whose job is to centralize identity, SSO and SCIM for the workload organizations beneath it. Those workload organizations are called linked organizations. The parent itself carries no workloads, no Claude API keys and no Admin API keys. To get a Compliance Access Key, the key type that Claude Enterprise organizations use for the Compliance API, go to **Organization settings** in claude.ai. Claude Console is not the place to create one.